An IT administrator's script found no network upgrade proposal in the agent's reply and caught no file-saving call either. He needs one more place to look, without picking up last week's proposal by mistake.

For Claude Agent SDK plan mode (`permission_mode="plan"`, where the agent plans without executing), the Claude Cookbook chief of staff notebook uses Claude's internal plan directory, `~/.claude/plans/`, as a safety net when other methods fail. It reads only the most recent plan file, and only one from the last 5 minutes (`max_age_seconds` defaults to 300). The core of its Python helper:

```python
claude_plans_dir = os.path.expanduser("~/.claude/plans")
plan_files = sorted(
    glob_module.glob(os.path.join(claude_plans_dir, "*.md")),
    key=os.path.getmtime,
    reverse=True,
)
if not plan_files:
    return None, None
most_recent = plan_files[0]
file_age = datetime.now().timestamp() - os.path.getmtime(most_recent)
if file_age > max_age_seconds:
    return None, None
```

The helper also returns `None, None` when the directory does not exist.